A follow-up Claude API request won't find a file that Claude wrote in the sandbox during the previous call if it starts in a different container, and a new container is the default for each request that uses the code execution tool. To continue in the earlier sandbox, the developer takes the container ID from the earlier response and passes it back. The name for this technique is container reuse.